Network changes at a chain of climbing gyms take a week to approve, so the engineer connecting a membership MCP server to claude.ai wants to file every request in one ticket. The company's Claude organization uses an IP allowlist, and outbound traffic leaves through a forward proxy.

For an MCP tunnel in Claude Enterprise, the ticket has three items. First, the firewall must allow DNS and outbound connections on TCP 443 to the required hostnames. Second, because the organization has an IP allowlist, an Owner must add the egress address of the deployment or of its forward proxy. Third, the forward proxy must be set up before the install.

That third step can be skipped when it was already done for this install, or when following the "Add a host" procedure, which copies the first host's files.